`client.beta.organization.claude_tag.bundles.repositories.retrieve` in the Python SDK takes a Claude Tag Bundle's ID and returns both of its GitHub repository lists in one request. It belongs to the Claude Tag API (beta, Claude Enterprise only). The JSON response contains `"type": "bundle_repositories"`, `bundle_id`, `repositories` for write access, and `read_only_repositories`.

```python
client = anthropic.Anthropic()

result = client.beta.organization.claude_tag.bundles.repositories.retrieve(
    "capp_011CZkZjLP1cWxj5EtMmdgbq"
)

for repository in result.repositories:
    print(repository)
```